**What listed plugins in anthropics/claude-plugins-community have gone through**

The README of anthropics/claude-plugins-community, a now-deprecated GitHub mirror of the community plugin marketplace for Claude Cowork and Claude Code, makes a claim about every plugin it lists. Each one, the README says, has been submitted via claude.ai, has passed automated security scanning, and has been approved for distribution. The submission link it gives is clau.de/plugin-directory-submission.